Halfway through a storage migration, the admin of a crossword-hint service sees the old Amazon S3 bucket's name in two places on the same Claude Platform workspace and wonders whether changing one is enough.

It isn't, in this case. A workspace on Enterprise Frontier Safeguards (EFS), a beta feature, can name a customer-owned bucket under two Claude Console settings:

- **Sealed Safety Data storage**, where the new bucket is always selected during a move.
- **Safety Case and Transcript storage**, where the new bucket is selected too if this setting uses the old bucket.

Because both settings show the old bucket, the admin picks the new one in each and then saves. The old bucket isn't taken off first, since new Sealed Safety Data could then go to Anthropic-managed storage.